**Q: How far back in the Opus line does schema-matched JSON go? I need exact IDs for a config allowlist.**

Structured outputs, the Claude Platform feature that makes a response follow a JSON schema included in the request, are supported on seven Opus models, from Opus 4.5 up to Opus 5.6:

- `claude-opus-5-6`
- `claude-opus-5-5`
- `claude-opus-5`
- `claude-opus-4-8`
- `claude-opus-4-7`
- `claude-opus-4-6`
- `claude-opus-4-5-20251101`

When you fill in the allowlist, note that the Opus 4.5 ID carries a date suffix, `20251101`, while the other six Opus IDs have none. The feature has stable status on the Claude API.